A nightly job at a restaurant group rewrites an agent's note about supplier delivery days. Chen, who built the job, counts seven runs in a week but finds only two new entries in the note's history. He suspects that five updates were lost.

The note is a memory in a memory store on Anthropic's beta API, and the history entries are memory versions. The rule has two halves. Every change to a memory adds one version, but an update in which nothing changes does not give the memory a new version. If the delivery days differed on only two nights, two new versions is the expected count.

Chen should therefore compare the versions against actual changes and not against the number of update runs. He can list them with:

```
GET /v1/memory_stores/{memory_store_id}/memory_versions
```